Researching an account with Common Room data means reading activity of several kinds: what the account does in the product (1st-party product signals), how it takes part in the community (2nd-party community signals), what outside events suggest about it (3rd-party intent signals), and the state of the relationship itself (relationship signals). These four categories are laid out in signals-guide.md, titled "Common Room Signal Types — Interpretation Guide", which the Common Room plugin includes as a reference for its account-research skill.